A volunteer treasurer for a community garden wants one API request that makes Claude produce a simple budget spreadsheet. He has used `client.messages.create` for text before, but he doesn't know how to switch on spreadsheet creation.

The Excel example in Anthropic's Claude Skills Cookbook adds two things to the call. The `container` parameter lists the built-in skill, with type `anthropic`, ID `xlsx` and version `latest`. The `tools` parameter adds the code execution tool, because Skills create their files during code execution. The example runs on `claude-sonnet-5-5` with `max_tokens` set to 4096:

```python
response = client.messages.create(
    model="claude-sonnet-5-5",
    max_tokens=4096,
    container={
        "skills": [
            {"type": "anthropic", "skill_id": "xlsx", "version": "latest"}
        ]
    },
    tools=[{"type": "code_execution_20250825", "name": "code_execution"}],
    messages=[{
        "role": "user",
        "content": "Create an Excel file with a simple budget spreadsheet"
    }]
)
```

The cookbook also says that Skills require beta headers, which its notebooks set automatically.